Port 443 with `GET`, `HEAD`, and `OPTIONS` is all that Claude gets when a Claude Tag host rule permits a host and specifies nothing more; that rule is an allow domain entry. All ports, all methods, and all paths are matched when the rule refuses the host instead, which makes it a block domain entry. Check the gaps before relying on the latter, because some access, including pages opened with Claude's fetch tool, isn't stopped. Both types are created in a Bundle via the Claude Tag API (beta, Claude Enterprise organizations only).